# Worked example: which Claude Code setups does the BAA cover?

A Claude Enterprise organization has applied the unified HIPAA configuration, and an Owner is sorting its Claude Code setups by whether the Business Associate Agreement (BAA) covers them. Protected health information (PHI) may be processed only in covered ones.

| Setup | Result |
|---|---|
| Terminal, Claude Enterprise sign-in, direct connection to Anthropic | Covered |
| Terminal through a cloud provider, LLM gateway, or custom base URL | Not covered |
| Claude Console API key | Not covered, unless that Console organization has zero data retention (ZDR) |
| VS Code or JetBrains extension | Not covered |
| Local session in the Code tab of Claude Desktop | Covered once an Owner has Desktop on |
| Cloud session | Covered once an Owner has cloud sessions on |
| Remote Control | Covered once an Owner has it on |

An Owner's switch is also the condition for Cowork (local mode), for unified Claude (Chat and Cowork unified), and for cloud scheduled tasks, which are turned on after unified Claude.

One developer asks about a cloud session that uses the GitHub integration and network access. The session is covered, but those two features are not, even after an Owner enables them. The same holds for other connectors and MCP servers, plugins, desktop extensions, Claude in Chrome, external websites, Computer access, and beta or research preview features not marked covered.

The analysis differs for an organization that has ZDR for Claude Code and has not switched. Its BAA reaches Claude Code (local mode) through ZDR, leaving out Cowork, unified Claude, cloud sessions, cloud scheduled tasks, and Remote Control. Applying the unified configuration, which is meant to replace ZDR, would not remove ZDR. That organization should contact its Anthropic account team before any change, and should not apply the configuration if it wants to keep access through ZDR.